Something looked wrong with one call that your Java service made to Claude, and you want Anthropic to examine it. The report needs to point at that exact request, so include its ID. The API sends the ID back as a response header named `request-id`. With the Anthropic Java SDK, make the call as a raw response and then read the header with `requestId()`:

```java
Optional<String> id = client.messages()
    .withRawResponse()
    .create(params)
    .requestId();

id.ifPresent(value -> System.out.println("Request to report: " + value));
```

`client` stands for your `AnthropicClient`, and `params` for the message parameters.